The header is done, but the rest of the file is blank. A developer on a window-cleaning quote app knows how estimates should be worked out and wonders how to lay that knowledge out for Claude.

He is writing `SKILL.md`, the required file of an Agent Skill (packaged instructions that Claude uses when relevant). After the `---` that closes the YAML frontmatter, the template continues as Markdown: a title heading in the `# Your Skill Name` position, then `## Instructions` for clear, step-by-step guidance Claude should follow, then `## Examples` for concrete examples of using the Skill.

```markdown
---
name: window-quotes
description: Drafts window-cleaning quotes. Use when a customer asks for a price.
---

# Window Quotes

## Instructions
1. Count panes per floor.
2. Add the ladder surcharge above the ground floor.

## Examples
Twelve ground-floor panes: quote without the surcharge.
```